**My routine is to finish an analysis in Excel and then build slides from it. With Claude Cowork, do I have to start a new session for the PowerPoint part and explain everything again?**

No. In Claude Cowork, Anthropic's desktop surface for agentic knowledge work, Claude can work across both Excel and PowerPoint and carry context from one application to the other. The result is that an analysis and the deck that presents it happen in a single session. What Claude worked out in the spreadsheet stays available to it when the task moves on to the slides.